# Case study: an end customer adopts a second Anthropic organization

A product built on Claude Platform represents each end customer with a user profile and sends that profile's ID, for example `uprof_011CZkZCu8hGbp5mYRQgUmz9`, on all requests made for the customer. With the ID, Anthropic can tell this customer's traffic from the platform's own and from that of other customers, and a restriction or ban can be limited to one profile.

One customer had earlier used an enrollment link to connect its profile to an Anthropic organization in the Verification Portal. It later wanted the profile attached to a newer organization.

**First attempt.** The platform issued a link, and the portal answered **This partner profile is already linked to a different organization**. A user profile links to one organization, so nothing changed.

**The fix.** An admin or owner of the organization currently holding the link had to unlink the profile under **Linked accounts** in the portal. The platform then created a new link.

**A delay.** That link expired before an admin or owner of the newer organization opened it and logged in. The portal displayed **This invitation has expired** and advised asking the platform for another. One more call produced a fresh link, which the admin used. Creating a link never cancels earlier ones, so any unexpired link from before would have remained usable as well.

**A side question.** The admin asked whether zero data retention (ZDR) could be requested from the same link. End customers apply for ZDR from the enrollment link if Anthropic has told the platform that they do. ZDR has separate conditions and a status field of its own.